# Runbook: Signing Secret Changes for Inference Hooks

This runbook covers the signing secret that Anthropic uses when calling an Inference hooks AI security server, the HTTPS service that a Claude Enterprise organization runs to allow or deny requests.

## Loading a secret

Strip the `whsec_` prefix and decode the remainder with standard base64, the alphabet that includes `+` and `/`. A URL-safe decoder yields incorrect key bytes whenever those characters appear, and they appear in most secrets.

## First secret in an older organization

A secret is required to enable Inference hooks, and with one in place every request is signed, the connection test included. An organization that turned the feature on before that requirement still sends unsigned requests.

1. Keep accepting unsigned requests for now.
2. Have the administrator generate a secret.
3. When the administrator confirms that it exists, start rejecting anything unsigned.

## Rotation

The switch to a new secret is immediate, but old signatures linger. Expect them for about a minute afterward, along with requests that were already in flight.

1. Configure the server to accept a signature from either secret during the switchover.
2. Remove the previous secret after those stragglers have passed.

## If verification fails afterward

Confirm how the server computes the signature. It should be an HMAC-SHA256 over `{webhook-id}.{webhook-timestamp}.{raw body bytes}`, using the values of those two headers. The `webhook-signature` header has one or more `v1,<base64>` values separated by spaces, and a constant-time match with any of them passes. Also confirm that the HMAC sees the body as received. JSON parsing or re-encoding beforehand is a common cause of verification bugs.